Halfway through reading months of Claude events page by page, a ferry-booking company's import job has to move to a fresh credential. Its developer fears a gap in service and a restart from page one.

Claude's Compliance API allows the swap with neither. The procedure is the same for a Compliance Access Key (created in claude.ai) and a Console Admin API key (created in the Claude Console):

1. Create a new key with the same scopes.
2. Update the job to use the new key.
3. Verify that the job succeeds with it.
4. Delete the old key.

The order matters because deletion takes effect on the next request. The job's saved position survives the change: pagination cursors are scoped to the organization, not to the key, so a cursor stored under the old key remains valid under the new one.